**My JSON sometimes ends mid-object on Claude Haiku 5.5. Which cut-off tips aren't meant for me?** *First project with structured outputs, so I'd rather not chase the wrong fix.*

Three notes in Anthropic's troubleshooting entry "The JSON is cut off" describe only models later than Claude 5.5:

- the note on leaving room for twice the output
- the note on output that the response doesn't return
- the note on stopping before the limit

Claude Haiku 5.5 isn't a later model. It sits with Claude Mythos Preview and the other models whose version number is 5.5 or lower, so skip those three notes when you diagnose truncated structured outputs from it on the Claude API. They become relevant if you move to a model later than Claude 5.5.